# Comparison: how each input type is checked under `"oversized_image": "error"`

In the Claude Messages API, an image block that carries `"transformations": { "oversized_image": "error" }` is called a marked image: the request is rejected if that image would be resized. When the check runs, and how much the error reveals, depends on how the content arrives.

| Input | Messages API | Position in the error | Token counting endpoint |
|---|---|---|---|
| Embedded base64 image | Checked | Yes, such as `messages.0.content.0` | Rejected just as Messages would reject it |
| Image by URL | Checked after the bytes are fetched | No | Refused; not fetched |
| Image by file ID | Checked after the bytes are fetched | No | Refused; not fetched |

Embedding has two practical advantages. The error points at the failing block, and the Token counting endpoint, which honors `transformations`, can show whether the image fits unresized before any inference runs. A URL or file ID image gets neither: its rejection has the same wording minus the leading position, and its first check comes with the Messages request itself.

PDFs sit outside the table. The server rasterizes their pages at dimensions the caller can't control, and the `document` block does not take `transformations`. An image block placed inside a document's content is an ordinary image block and takes the field. For coordinate work on PDF content, rasterize the pages yourself and send them as pre-resized images.

One more outcome applies to marked images. If the API can't determine the dimensions, it refuses the image and says that the source dimensions could not be determined, which is a different message from the resize error. An image set to `"error"` therefore never arrives at the model resized.